**Prompt Injection Classifiers Interest Form**

The Prompt Injection Classifiers Interest Form is the form Anthropic invited developers to fill out if they wanted injection protection on custom computer or browser use tools. As of Anthropic's May 13, 2026 best-practices article, Claude's built-in classifiers did not run on requests that used custom tool definitions in place of the official `computer_20251124` tool type. Anthropic said it was actively exploring how to extend the protection to such implementations and would follow up as the capability became available.